An events company is preparing a large webinar. Hana, its developer, must build a sign-up form that copes with limits on how often Zoom can be called, and she is also curious about keeping a live connection open to Zoom.

Zoom's official REST API samples include `sample-registration-app`, which shows webinar registration with rate limits and fits her sign-up form. For the live connection, `websocket-js-sample` is a WebSocket connection demo, and `websocket-redis-example` shows a WebSocket used with Redis. The same group contains `task-manager-sample`, described as a unified build flow showcase.

Each repository is under `github.com/zoom`, such as https://github.com/zoom/sample-registration-app. The Zoom plugin for Claude in Anthropic's `knowledge-work-plugins` repository lists all four in `community-repos.md`, its curated file of Zoom samples.